# Troubleshooting: "I Can't Find How to Turn On Multilingual Support in Claude"

**Symptom.** A developer wants Claude to work in German or Korean and searches for an option that activates other languages in the Messages API or in Claude Managed Agents.

**Cause.** The capability needs no activation. Multilingual support, meaning Claude's ability to read and write languages beyond English, is permanently on for Messages API requests. Managed Agents behaves the same way: it is always on there too.

**Check the platform.** Both APIs provide multilingual support for all models on the Claude API, on Claude Platform on AWS, and on Claude Models on Google Cloud (Anthropic managed). On any of those three, no enabling step has been missed in either API.

**If replies arrive in the wrong language.** Claude infers the response language from the conversation, so give it an explicit instruction. The system prompt is the most reliable location. For translation, name the two languages involved:

```
Translate the user's message from German to Korean. Respond with only the translation.
```

**If the language is right but quality is weak.** Work on the prompt. General prompt engineering techniques, the same methods used to write effective instructions for any task, improve multilingual output as well. Three language-specific practices also apply:

- State the input and output languages, which improves reliability.
- Send text in its native script instead of a transliteration.
- Account for cultural and regional context, since effective communication often takes more than pure translation.